After a deploy, a DevOps engineer finds an agent session frozen on a tool call. He had stopped the process that hands out jobs while the agent was partway through a turn. His stack follows the openshell-policy reference in Anthropic's claude-quickstarts repository, which runs Claude Managed Agents tools in OpenShell sandboxes.

The reference's ARCHITECTURE.md describes this outcome. When the dispatcher is stopped mid-turn, `on-work.sh` stops the sandbox, and that kills the worker without its own shutdown. The session can then stay parked on its tool call until someone runs the resume command for it:

```
agentpolicy resume --session
```

The document also names a possible improvement that is still an open point: signalling `ant` inside the sandbox first would let it hand the work item back before the sandbox stops.